`state.type` is the field to check in the response of the Admin API's Get Compliance Settings endpoint. For a linked Claude Console organization (one under a Claude Enterprise parent) with Enterprise Frontier Safeguards (EFS), the value `enabled` confirms that the Compliance API is on. Call the endpoint with the Console Admin API key created after the EFS and Enterprise Data Controls terms were accepted. The visual equivalent is at `platform.claude.com/data-controls/compliance`, where the **Compliance API** toggle is locked on.